Three days before a filing deadline, a paralegal at a small firm has four chores left. She must find relevant rulings from both federal and state courts, gather the details of each case, check the case references in a draft brief, and arrange to hear about later developments.

Each chore matches a capability of the CourtListener plugin for Claude, which connects Claude to the Free Law Project's legal research platform. Its marketplace listing says that users can search case law across U.S. federal and state courts, retrieve full case metadata (the descriptive details recorded about a case), and extract legal citations and verify them against a canonical database. For the last chore, users can set up alerts for new opinions or for updates to a docket, the court's running record of a case. She adds the plugin with "Add to Claude" on its listing.